Usage tier placement on the Claude API is automatic: an organization is put on a tier without choosing one itself. A usage tier is a level that has its own spend limits and rate limits. The placement is not permanent, because an organization can move to a higher tier over time.